**Q: SKILL.md format for Claude Code? What goes where?**

The file has two parts. It opens with YAML frontmatter, a metadata block set between two `---` lines, which holds the skill's `name` and `description`:

```yaml
---
name: pr-review
description: Reviews pull requests for code quality. Use when reviewing PRs or checking code changes.
---
```

Everything under the closing `---` is the instructions themselves. For the `pr-review` skill above, that would be your review checklist. For another skill it could be formatting preferences, or anything else Claude needs to know to carry out that task. Claude Code uses the description to decide whether the skill fits a request, and the text below the frontmatter tells Claude how to do the work.